The `anthropic-version` header is accepted by the Claude API's Remove User endpoint, `DELETE /v1/organizations/users/{user_id}`, which removes a member from the organization. Its value is a string, and the header is optional on this endpoint. A curl call to the endpoint can include it with this flag:

```bash
-H 'anthropic-version: 2026-10-21'
```